While building an inventory system for a game, Felix introduced several new types and wrote one long, tangled function. He also wants confirmation that he followed the rules in his project's CLAUDE.md file.

The PR Review Toolkit plugin has an agent for each concern. The type-design-analyzer agent analyzes type encapsulation, reviews how invariants are expressed and rates type design quality. The code-reviewer agent checks CLAUDE.md compliance, detects bugs and issues, and reviews general code quality. The code-simplifier agent simplifies complex code, improves clarity and readability and applies project standards, while preserving functionality.

In the plugin's `review-pr` command, the aspects `types`, `code` and `simplify` cover these areas. Simplification comes after the code has passed review, at which point Felix can run:

```
/pr-review-toolkit:review-pr simplify
```